The m5-onboard skill in Anthropic's cwc-makers plugin states that native-USB ESP32-S3 boards (Cardputer, Cardputer-Adv, CoreS3) enter download mode, the ROM bootloader used for flashing, only through a physical BtnG0+BtnRST button sequence. The buttons hold GPIO0 low across a reset pulse, and no software path exists because the chip has no DTR/RTS bridge. The skill tells Claude not to automate the step with `esptool --before default_reset` or pyserial's DTR/RTS. Both are no-ops on native USB, where the pins aren't wired to EN, and adding them only hides the real prompt.